**A paused job that timed out anyway**

An accounting app uses an agent to reconcile a year of invoices. The job paused on Friday at the spending cap, nobody touched it, and by Monday it had ended with a timeout. The developer had assumed a paused job would wait forever.

In Claude Managed Agents (beta), this job is a workflow run, the execution of an agent-written program that coordinates other agents. Each run has a lifetime limit, which the agent can set when it starts the run. Pausing doesn't stop that clock, so a run left paused can end with `timeout_error`. Time the run spends waiting on your client counts toward the lifetime as well.

The app should alert someone when `workflow_run.status_idle` arrives and answer waiting calls promptly. For a budget pause, raising or removing the budget resumes the run, unless an interrupt also paused it.